**Support reply: "my polling loop feels slow and I never see partial text"**

Thanks for the details on your recipe assistant. Your setup on Claude Managed Agents (beta, `anthropic-beta: managed-agents-2026-04-01`) is in the right order. You saved the agent configuration with CreateAgent (`POST /v1/agents`), which sessions require up front, then called CreateSession (`POST /v1/sessions`) and posted the user's message with SendEvents (`POST /v1/sessions/{session_id}/events`). The changes belong on the reading side.

**Replace the loop with a stream.** You are polling ListEvents (`GET /v1/sessions/{session_id}/events`). The streaming alternative is StreamEvents, which delivers the session's events over SSE (server-sent events). In Python and TypeScript the method is `client.beta.sessions.events.stream`, and in Go it is `client.Beta.Sessions.Events.StreamEvents`.

**Opt in to previews.** A plain stream does not include the live-preview events `event_start` and `event_delta`. Ask for them with the optional `event_deltas[]` parameter:

```
GET /v1/sessions/{session_id}/events/stream?event_deltas[]=agent.message
```

The parameter also takes `agent.thinking`.

**Keep sending through SendEvents.** The stream carries events to you. Follow-up user messages and tool results still travel in the other direction as a `POST` to `/v1/sessions/{session_id}/events`.

**Check your history screen.** You mentioned that some conversations and messages are missing from it. ListSessions (`GET /v1/sessions`) is paginated, and so is ListEvents, so a screen that reads only one response can be incomplete. For the header of a single conversation, GetSession (`GET /v1/sessions/{session_id}`) returns that session's details directly.